A network administrator wants requests from an internal Python tool to identify themselves as that tool. The developer set a custom user agent in capital letters, but the gateway logs showed two lines per request: `User-Agent: Anthropic/Python ...` and `USER-AGENT: my-app/1.0`.

That was the `0.x` behaviour of the Anthropic Python SDK. Version 1 matches header names case-insensitively everywhere it merges headers, so the same code sends only `USER-AGENT: my-app/1.0`:

```python
from anthropic import Anthropic

client = Anthropic(default_headers={"USER-AGENT": "my-app/1.0"})
```

An entry replaces any header of the same name, whatever its casing, instead of being sent alongside it. This includes the headers that the SDK sets itself. The rule applies to entries in `default_headers`, `extra_headers`, `with_options(default_headers=...)` and the `ANTHROPIC_CUSTOM_HEADERS` environment variable. Upgrading to version 1 clears the duplicate without any change to the developer's capitalisation.